Supported models for refusals and fallback on Claude Platform number twelve. A refusal is a request declined by a safety classifier, and fallback retries it on another model.

- Fable: `claude-fable-5-2`, `claude-fable-5-1`, `claude-fable-5`
- Mythos: `claude-mythos-5-2`, `claude-mythos-5-1`, `claude-mythos-5`
- Opus: `claude-opus-5-6`, `claude-opus-5-5`, `claude-opus-5`
- Sonnet: `claude-sonnet-5-6`, `claude-sonnet-5-5`
- Haiku: `claude-haiku-5-5`

Server-side fallback, a beta feature, lets you name only permitted models.